Crossword fans open a hint app built on the Claude API, each in a separate conversation that begins with the same instructions. They ask for a nudge, stare at the grid for twenty minutes, then ask again. Automatic prompt caching is on, and the developer wants to tune it.

Two adjustments are available. An explicit breakpoint on the static prefix suits many independent conversations that share that prefix. It also suits prefix layers that change at different rates, such as permanent instructions followed by a daily puzzle. Nothing dynamic may sit above the breakpoint, so that content goes in the user turn.

The second adjustment handles pauses. Where gaps between calls run past five minutes, the developer can use the 1-hour TTL (time to live) or a keep-alive. A solver who starts at breakfast and returns after dinner is still out of reach, because the 1-hour TTL does not cover calls that are hours apart.